An exporter can walk every `artifacts` array in every Claude Enterprise chat and still end up without some things Claude created. In the Claude Compliance API, items whose IDs begin with `cart_` are never placed in those per-message arrays, so a second retrieval step is needed. Its results won't identify the originating chat for each item. The items are code artifacts, and the endpoint for that step is List code artifacts.